**Avoiding a 400 after changing `system` or `tools` on a message thread**

A 400 can come back when a conversation moves to a new message thread (beta, Claude Messages API) with a different system prompt or tool list. On Claude Opus 5.6, Claude Sonnet 5.6, Claude Haiku 5.5 and several other models, changing `system` or `tools` invalidates the `thinking` and `redacted_thinking` blocks already in the history. Sending the conversation without any of those blocks prevents the error. With the SDK thread helper, forking won't do that, since a fork retains them. The route that works is taking the thread's `params`, stripping the blocks from `messages`, and creating the new thread from the result.